**Q: I'm looking at the versions of a memory managed by `anthropic_beta_bedrock_memory`. One of them must carry a "latest" flag, right? I just can't find the field.**

There isn't one. Memory versions don't have a flag that marks the latest version. To identify it, compare each version's ID with the memory's `memory_version_id`.

In the Anthropic Terraform provider, `memory_version_id` is a read-only string attribute of `anthropic_beta_bedrock_memory`, the resource for a text document at a path inside a memory store. It holds the ID, in the form `memver_...`, of the memory version that contains the memory's current content. The version whose ID matches that value is the one holding what the memory says now.